**Test file walkthrough: model support for programmatic tool calling as Python sets**

Programmatic tool calling lets Claude call your tools from code in a code execution container. Its Messages API model support can be written as plain Python sets, with assertions that state how the four platforms relate. The strings are model display names and not request identifiers.

```python
FABLE = {"Fable 5.2", "Fable 5.1", "Fable 5"}
OPUS = {"Opus 5.6", "Opus 5.5", "Opus 5", "Opus 4.8",
        "Opus 4.7", "Opus 4.6", "Opus 4.5"}
SONNET = {"Sonnet 5.6", "Sonnet 5.5", "Sonnet 5", "Sonnet 4.6"}
HAIKU = {"Haiku 5.5"}
MYTHOS = {"Mythos 5.2", "Mythos 5.1", "Mythos 5"}

aws = FABLE | OPUS | SONNET | HAIKU
google = foundry = aws | MYTHOS
claude_api = google | {"Mythos Preview"}

assert len(aws & google & foundry & claude_api) == 15
assert claude_api - google == {"Mythos Preview"}
assert not any(m.startswith("Mythos") for m in aws)
assert len(claude_api) == 3 + 4 + 7 + 4 + 1
```

The first assertion captures the portable core. The three Claude Fable models, seven Opus models, four Sonnet models and Haiku 5.5 named in the sets make fifteen, and all of them are listed on every supported platform.

The second isolates Claude Mythos Preview. It is the one model that the Claude API lists and that Claude Models on Google Cloud (Anthropic managed) and Microsoft Foundry (hosted on Anthropic) lack. Claude Platform on AWS lacks it as well.

The third shows that Claude Platform on AWS has zero Mythos entries, against three on the Google Cloud and Foundry offerings and four on the Claude API.

The last adds up the Claude API list by family: three Fable, four Mythos (counting Preview), seven Opus, four Sonnet and one Haiku.